**Q: I'm new to the Claude marketplace and saw something called Guidepoint in there. What is it for?**

Guidepoint is a plugin in the Claude marketplace, and its listing describes it as "Real-time access to trusted expert knowledge." The purpose it states is to embed expert insights directly into research and decision-making workflows, in real time. The expert material comes from interview transcripts: according to Guidepoint's listing, Claude pulls verbatim excerpts from more than 100,000 of them through the plugin. You install it with the "Add to Claude" option on its marketplace page.